**Q: Am I right that Anthropic's work on defending critical systems goes beyond software code and includes research with a national lab?**

Yes. Anthropic says it partners with the organizations responsible for the world's most critical software and infrastructure, and its cybersecurity solutions page gives two examples of the range. One is Project Glasswing's work hardening systemically important code. The other is Anthropic's research with Pacific Northwest National Laboratory (PNNL) on defending cyber-physical systems. Anthropic groups both under "Defending mission-critical systems," which is one of the three parts of its commitment to cyberdefense, along with supporting open-source security and advocating for policy that backs defenders.